Kwame inherited a CI job from a colleague who left. It defines a variable called `CLAUDE_TEST_POOL_ID`, and he needs to point the job at a newly created test setup but doesn't know what value belongs there.

The job follows Claude Code's example test script for self-hosted environments, which are in public beta on Team and Enterprise plans. That script reads the test environment's ID, a value of the form `ccpool_...`, from `CLAUDE_TEST_ENVIRONMENT_ID`. `CLAUDE_TEST_POOL_ID` is the legacy spelling, and the script falls back to it:

```bash
: "${CLAUDE_TEST_ENVIRONMENT_ID:=${CLAUDE_TEST_POOL_ID:-}}"
```

Kwame can find the ID in two places. The environment's detail dialog on the **Cloud environments** admin page on claude.ai shows it, and the create-environment call returns it when an environment is created programmatically. The ID has to name an environment served by a runner on the host where the script runs.